**Context, connectors and approval in Anthropic and Andela's December 2026 webinar**

A person who uses Claude without any link to their own tools supplies background by hand, copying material and pasting it into the conversation. Anthropic and its partner Andela aimed the webinar "Connectors: put Claude to work in the tools you use every day," scheduled for December 18, 2026, at people with exactly this habit. A connector links Claude to a tool such as email, a calendar, files or chat. The webinar shows connectors doing two jobs: bringing in the context that a user would otherwise paste, and letting Claude take action.

The case for the first job was to be made by comparison. The session was set to answer a single request twice, once with access to the user's work and once without it. It would then explain why the difference between the two answers changes what the user can trust.

The second job, taking action, raises the matter of control. The part of the webinar on adding a connector was planned to cover three things. Attendees would learn where connectors are found in Claude, then how to add one, and then how to choose what Claude can do on its own and what needs their approval. In the planned lesson, that division between independent work and work that waits for approval is a choice the user makes, taught together with the setup itself.